Putting confidential IP or patient data into public AI models, or making consequential decisions without human review, are examples of practices an organization should explicitly prohibit. Such prohibitions, along with clarity on acceptable applications, are the job of usage guidelines. Deciding who may use AI systems and which data they may reach falls to access controls, which match role-based permissions to responsibilities and data sensitivity. Both belong to the governance framework in Anthropic's Enterprise AI Transformation Guide for Life Sciences.